A team edits only the model name in its Claude API requests and leaves everything else alone. The requests may still end up running a level above or below where they ran previously, even though no reasoning setting was touched. The cause is an unset `effort` parameter combined with defaults that vary by model. A cost review should note whether `effort` is specified in the code and look up, never assume, the default of the old model and the new one.